# True or False: Five Claims About Claude Managed Agents

Claude Managed Agents is Anthropic's configurable agent harness for long-running, asynchronous work. Test each claim before reading the verdict.

**1. "You must be accepted into the beta before using a sandbox."**
False. The product is in beta, yet no application is needed for cloud or self-hosted sandboxes. The condition is that your organization does not have HIPAA readiness enabled.

**2. "So every part of the beta is open without a request."**
False. Two features, dreaming and MCP tunnels, sit in a narrower research preview. Enabling them starts with the access form at https://claude.com/form/claude-managed-agents.

**3. "An agent can reach tools beyond the sandbox's shell and files."**
True. Alongside Bash and file operations, the built-in set has web search and fetch, plus MCP servers, which link Claude to external tool providers.

**4. "Web access is all or nothing."**
False. The tools that search the web and retrieve URL content can be limited by domain, using either an allowlist or a blocklist. The limit is optional.

**5. "Zero Data Retention (ZDR) never applies to Managed Agents."**
Nearly true. The product is not eligible for ZDR, with a single exception: self-hosted Claude Managed Agents under Legacy ZDR, where you store the session data yourself. That term means the whole Managed Agents service running on your infrastructure, which is a different option from a self-hosted sandbox.